**Fractional cents and zero readings in a member's current spend**

A spend figure such as `"12050.5"` from the Claude API is valid: it is 12,050.5 cents when `currency` is USD, and fractions of up to three decimal places occur because metered usage isn't rounded to whole cents. A figure of `"0"` needs care, since it is also what appears while the spend reading is temporarily unavailable. This non-negative decimal string, the member's spend to date for the current period in minor currency units, is `period_to_date_spend` in the `SpendSummary` object.